Within Amazon Ads Optimizer – Automations.app, a plugin of 12 Amazon Ads skills in the Claude marketplace, `amazon-ads-attribution-qa` handles reconciliation. The listing states that it reconciles the sales and purchases that Amazon Ads reports. The comparison runs along three lines: across ad products, across totals and across attribution definitions, meaning the definitions by which sales and purchases are credited to ads.